Last week Beatriz restricted her company's Claude Code installations to run only the hooks her team deploys. Now a developer reports that a plugin won't install, one whose marketplace sets it up by running a command on the machine. She never touched any plugin setting.

The two are linked by default. `disableCommandPluginSources`, a managed-only setting in Claude Code v2.1.229 or later, blocks the `command` plugin source. When unset, it follows `allowManagedHooksOnly`, so an organization that limits hook execution to managed settings gets command sources disabled too. To allow them explicitly, Beatriz sets this in managed settings:

```json
{
  "disableCommandPluginSources": false
}
```

The link doesn't extend to every hook restriction. An application that passes `disableAllHooks: true` in the Agent SDK's `managedSettings` option doesn't by itself disable command sources.